Environment webhooks in Claude Managed Agents (beta) are `environment.created`, `environment.updated`, `environment.archived` and `environment.deleted`. `environment.updated` requires at least one changed field, so a no-op update emits nothing. Re-archiving an already-archived environment also emits nothing, while `environment.deleted` does fire when an already-archived environment is deleted. An environment's work items emit no webhook events.